A prompt cleared by mistake in Claude Code agent view can be recovered as long as the view is still open. Text that you last cleared, or cut with `Ctrl+K`, `Ctrl+U`, or `Ctrl+W`, returns with `Ctrl+Y`, but it does not survive exiting agent view. For a multi-line task description, break lines with `Ctrl+J` or `Shift+Enter`, or move the prompt into the editor set in `$VISUAL` or `$EDITOR` by pressing `Ctrl+G`. To look through every subagent before typing anything, press `Tab` on the empty input. The `claude agents` screen is in research preview, so these keys may change.